**Reviewing a PR that passes `description` and `rubric` as top-level arguments when creating a Claude Managed Agents session. Approve?**

Request changes. An outcome, the task description plus the rubric a grader scores against, isn't a session-create field in Managed Agents (beta). Keep `outcome`, `rubric` and `description` off `sessions.create()`. In Python, create a normal session:

```python
session = client.beta.sessions.create(
    agent=AGENT_ID,
    environment_id=ENVIRONMENT_ID,
    title="Financial analysis on Costco",
)
```

Then send a `user.define_outcome` event, which carries the description and rubric, through `client.beta.sessions.events.send`. If the author wanted one round trip, a single `user.define_outcome` can go in the `initial_events` array, where it is still an event. More than one there, or one without a `rubric`, rejects the whole create with a 400.